100,000 input tokens is the threshold that the anthropics/commerce-agents deployment guide recommends for server-side context editing, in which the API clears a conversation's oldest tool results. The figure matches the API's own default trigger. Each clearing has a cost: the messages that follow the cleared results are read again and not served from cache. Since the feature is in beta on every platform, the repository leaves it off with a value of 0 until a deployment sets `clear_tool_results_above_tokens`.